**A plugin marked `not_available` that a Claude Tag Bundle still accepts**

Seeing `not_available` on a plugin isn't proof that adding it will fail, because the value also appears when no one has picked a setting. Real blockers are deliberate. An administrator chose `not_available` for the plugin, or chose it as the marketplace default for a plugin without an organization-wide setting, or some group of members has an installation setting of its own. In those situations the beta Claude Tag API for Claude Enterprise organizations rejects the Bundle update with `400` and `plugin_not_available`.